**We have a capacity commitment. Does it cover Claude Opus 5.6?**

An organization running Claude Opus 4.7 under a commitment might assume that the arrangement follows its traffic to the newer model. It needs a separate capacity plan instead, and so does one starting from Claude Opus 4.8, 4.6, 4.5 or 4.1. The reason is a missing feature: Claude Opus 5.6 has no support for Priority Tier, the offering that such a commitment belongs to.